Once a Claude Managed Agents session exists on Amazon Bedrock, the tool list and the MCP server list are the only pieces of its agent configuration that can still be changed, and the change requires a session that is not running. Both lists are sent inside the `agent` field of the beta Update Session request, `POST /anthropic/v1/sessions/{session_id}`, as `tools` and `mcp_servers`. Passing null for the whole field counts as leaving it out, so the following body makes no agent change:

```json
{"agent": null}
```